**Q: I assumed `design-space-explore` in the claude-for-manufacturing plugin would simulate each design it generates and hand back results. Doesn't it?**

It does not. In Anthropic's claude-for-manufacturing plugin, `design-space-explore` does not run simulation. It produces the variants and the variant manifest that describes them. An analysis tool or a person then evaluates each variant and returns results, which the `trade-study-report` skill consumes.

The manifest's contract calls this the handoff boundary and gives it as the reason for two design choices. The `analysis_results` field is optional, and it lives on the individual variant row rather than in a separate payload.